Tomás is building a pre-call screen for a music-lesson app on Windows. Teachers should see a camera preview, pick among their cameras, microphones and speakers, and later mute a student.

Two helpers in the Zoom Video SDK cover this, according to the Zoom plugin's hierarchy guide in anthropics/knowledge-work-plugins. `IZoomVideoSDKVideoHelper` offers `startVideo()`/`stopVideo()`, `switchCamera(deviceId)`, `startVideoCanvasPreview(hwnd, aspect, resolution)` and `getCameraList()`. Each item in that list is an `IZoomVideoSDKCameraDevice` with `getDeviceId()`, `getDeviceName()` and `isSelectedDevice()`, which supply the dropdown label, the value to pass when switching, and the current choice.

`IZoomVideoSDKAudioHelper` offers `startAudio()`/`stopAudio()`, `muteAudio(user)`/`unmuteAudio(user)`, `getMicList()`, `getSpeakerList()` and `selectMic()`/`selectSpeaker()`.

```cpp
sdk->getVideoHelper()->startVideoCanvasPreview(hwnd, aspect, resolution);
sdk->getVideoHelper()->switchCamera(deviceId);
sdk->getAudioHelper()->muteAudio(user);
```